A night-shift nurse eats at odd hours and suspects her diet is short on vitamins and minerals, but counting calories alone tells her little about that. She wants something that follows her meals and says how good her overall eating is.

Alma, listed in the Claude marketplace, is described in its listing as an AI nutrition coach. The listing names three things it does. It tracks what the user eats. It monitors 25+ micronutrients per meal, so the nurse would see more than energy intake. And it scores diet quality in real time, using Harvard's Alternate Healthy Eating Index as the basis for that score. She can add Alma to Claude from its marketplace page, which has an "Add to Claude" button.